**`Get()`, `Retrieve()` and `retrieve()`: one operation, several spellings**

These method names all fetch a single memory, with its full content, from a Claude Managed Agents memory store (beta). The spelling depends on the SDK or tool:

- Go: `client.Beta.MemoryStores.Memories.Get()`
- C#: `client.Beta.MemoryStores.Memories.Retrieve()`
- TypeScript: `client.beta.memoryStores.memories.retrieve()`
- Java: `client.beta().memoryStores().memories().retrieve()`
- PHP: `$client->beta->memoryStores->memories->retrieve()`
- Command line: `ant beta:memory-stores:memories retrieve`

Among these, Go is the one that uses the verb `Get`.